**Security implications of SEP-3398**

SEP-3398 (Release Cycle Updates), accepted on 2026-10-14, introduces no new protocol attack surface, authentication behavior, or handling of user data in the Model Context Protocol (MCP). Its fixed calendar still permits critical security corrections during freezes through an emergency process. That process requires a full Core Maintainer vote, implementation review, and relevant validation while preserving coordinated disclosure. Public queue entries and release notes must not disclose embargoed vulnerability details prematurely.